The `anthropic_workspace_service_account` resource in the Anthropic Terraform provider (public beta) supports import, so an existing workspace membership of a service account can be brought into it. The import ID consists of the workspace ID, then a slash, then the service account ID. With the `terraform import` command, it looks like this:

```shell
terraform import anthropic_workspace_service_account.example_workspace_service_account '<workspace_id>/<service_account_id>'
```